Two minutes is the default wait after sessions drain in a Docker Compose upgrade of self-hosted Claude Managed Agents. Idle sandboxes use that time to save memory store files. For your own figure, add 1 minute to `CMA_SANDBOX_MAX_IDLE` from the old `.env`. Don't take the whole stack down afterward, since the backup depends on its database. From the old Compose directory, stop only the sandboxes, appending `cma-egress` where the egress gateway is in use:

```bash
docker compose stop sandbox
```